**Will I get a giant list of problems to wade through? What does the finished report look like?**

The body stays short. The seo-ai-visibility audit checklist in Anthropic's Small Business plugin tells Claude to put five findings in the body of the report and everything else in an appendix. Its sample report, written for a made-up business called Okonkwo Mechanical, opens with a one-line summary. It then lists five fixes in order, each with an impact rating and a time estimate. The first reads:

```
1. robots.txt blocks GPTBot and ClaudeBot        High impact · 10 minutes
```

The sample mentions nine more findings in the appendix, none urgent. It closes with what could not be checked: a customer portal at /account behind a login.